**Q: In the smb-onboard profile, country and currency are ISO codes and connectors go by their plain product names, right?**

Right on both counts. In the `## Business context` owner profile written by the smb-onboard skill of Anthropic's Small Business plugin, Country is an ISO 3166 two-letter code, such as GB, AU, NZ, US or CA. Currency is the ISO 4217 code the business invoices in, such as GBP, AUD or USD. Financial year end is a day and month, such as 30 June. Connected tools is a comma-separated list by product name, so "Trello" and never a registration name like "small-business:trello". Filled in, those lines could read:

```markdown
- **Connected tools:** Trello
- **Country:** AU
- **Currency:** AUD
- **Financial year end:** 30 June
```